**Pricing: the per-token reference for Claude models**

The Pricing page of the Claude Platform documentation publishes current per-token prices for every Claude model. Its address is platform.claude.com/docs/en/about-claude/pricing. Rates should be read for the specific model in use, since an item such as the price of a cache read differs by model and no single figure holds for all of them. Per-token rates are one input to a model comparison, which Anthropic advises making on cost per completed task.